Wen is building her first bundle of Claude Code skills. She created a hidden folder for the file that names the bundle, then dropped her skill into that same folder, and the skill doesn't load.

The fix is in the layout of a Claude Code plugin. The manifest, the JSON file that names the plugin, is saved as `.claude-plugin/plugin.json` inside the plugin directory. The folder can be created with:

```bash
mkdir -p my-first-plugin/.claude-plugin
```

Nothing except `plugin.json` belongs in `.claude-plugin/`. Components such as skills sit directly under the plugin root, which is the plugin's own directory, beside that folder. Wen should move her skill so that the layout looks like this:

```text
my-first-plugin/.claude-plugin/plugin.json
my-first-plugin/skills/hello/SKILL.md
```